**My Claude Code prompt hook returned `{"ok": true}` but I still got asked for permission. Shouldn't `ok: true` auto-approve the tool call?**

That's the expected behavior, because `ok: true` is not an approval. For a prompt hook (`type: "prompt"`, where an LLM evaluates the event and returns a JSON decision), `ok: true` makes Claude Code handle the action exactly as it would without this hook. Permission prompts therefore still apply, and you'll see the same dialog you would have seen with no hook configured. To allow or deny a permission request from a hook, use the `PermissionRequest` event and return its decision object from a command, HTTP, or MCP tool hook instead.